The Listen Labs plugin for Claude provides five tools, which its Claude marketplace listing names in this order:

- `list_studies`
- `get_study_responses`
- `get_response`
- `get_study_analysis`
- `search_across_studies`

Three of the names begin with `get_`, one begins with `list_`, and one begins with `search_`. The plugin that supplies them is meant for working with Listen Labs studies directly from Claude.